`IMeetingService` is the root from which the Zoom Windows Meeting SDK exposes core meeting features through getters. The Zoom plugin's guide in Anthropic's knowledge-work-plugins repository lists `GetMeetingAudioController()` for audio, `GetMeetingVideoController()` for video, `GetMeetingShareController()` for screen sharing, `GetMeetingChatController()` for chat, `GetMeetingRecordingController()` for recording, `GetMeetingParticipantsController()` for participants and `GetMeetingWaitingRoomController()` for the waiting room. Breakout rooms need an extra step: `GetMeetingBOController()`, followed by one of the `GetBO*Helper()` methods.

```cpp
IMeetingAudioController* audioCtrl = meetingService->GetMeetingAudioController();
```